# Briefing: the Ship Your First Managed Agent workshop

**What it is.** "Ship Your First Managed Agent" is a workshop sample in the `ship-your-first-managed-agent/` directory of Anthropic's GitHub repository anthropics/cwc-workshops. That repository collects materials from Code with Claude workshops run by Anthropic. The sample is not maintained and does not accept contributions.

**The scenario.** The story is fictional. At 2am, three pages (on-call alerts) fire inside half an hour: inventory is slow, checkout is slower, and cart is throwing errors. One person is on call for three services and does not yet know whether this is one problem or three. The participant builds an agent team that answers that question and hands over the postmortem.

**The starting point.** Participants begin with a working Streamlit on-call dashboard for a fictional e-commerce stack. Metrics, Logs and Deploys run out of the box from mock data. An SRE Agent panel appears on every page of the dashboard and is offline. Bringing that panel online on Claude Managed Agents is the whole exercise.

**The four parts.**

| Part | What is added | What appears |
|---|---|---|
| 1 | One agent with a runbook skill and custom tools | The root cause of one page |
| 2 | Multiagent: an incident commander and an investigator per page | Three threads working in parallel |
| 3 | Memory stores: team history and the agent's own notebook | Pattern recognition and team conventions followed |
| 4 | File output: a postmortem PDF | A download button in the dashboard |

**The division of labour.** Claude Code writes all of the code. For each part the participant pastes a single prompt, for example "give it memory", and then talks to the agent that was just built. Nothing is typed by hand.